# What a Managed Agents deployment binds together

A Claude Managed Agents deployment is a configured instance of an agent. It ties the agent to everything required to run it autonomously: an environment, credentials, initial events and, optionally, a schedule. The Anthropic Terraform provider, published as `anthropics/anthropic` and in public beta, reads a deployment through the `anthropic_beta_deployment` data source. Each part of that definition corresponds to a read-only attribute.

**The agent.** The `agent` attribute is a reference to the agent that the deployment runs, resolved to a concrete version. It holds two values: `id`, a String, and `version`, a Number.

**The environment.** Sessions created from the deployment run in an environment, and `environment_id` gives its ID.

**The credentials.** The `vault_ids` list names the vaults that supply stored credentials to those sessions.

**The initial events.** The `initial_events` list contains the events sent to each session immediately after the session is created.

**The attached resources.** The `resources` list shows what is attached to the deployment's sessions. It echoes the input with write-only credentials removed.

**The schedule.** The `schedule` attribute is a recurring cron schedule. When it is present, scheduled execution is enabled, and when it is null, the deployment is manual-only. The cron variant also carries computed timestamps for the next fire times and the last run.

Because the provider is beta pre-release software, Anthropic warns that breaking changes may require updates to a configuration.